**Python developer, first day on .NET: do I hand-write a project file before using Claude?**

*With pip I'd install a package and start typing. In C# I keep reading about `.csproj` files and I don't know who creates them.*

The `dotnet` CLI creates it for you. The standard setup for calling the Claude API from C# has four steps:

```bash
dotnet new console
dotnet add package Anthropic
# write your code in Program.cs
dotnet run
```

The first command gives you a console project with its `.csproj`, the project file used to compile your code. The second adds the reference to `Anthropic`, the official Anthropic C# SDK package. Then you edit `Program.cs` and execute it with `dotnet run`. Following these steps leaves you with both the project file and the package reference.